The honesty rule in the content rewrite guide of the seo-ai-visibility skill, part of Anthropic's small-business plugin, tells Claude: "Never write a fact the owner has not confirmed." The guide explains that rewriting is not inventing. It also names the risk behind the rule: specific detail is what makes a web page work, and that creates constant pressure to fill gaps with plausible numbers.